One question decides how to handle a 400 on your own retry: did a server tool run? If so, surface the error to the caller, since another try would execute and charge for that tool twice. If not, send the request again minus the token. This 400 can occur on the Claude API's server-side fallback beta, with a requested or fallback model later than Claude 5.5, after JSON output missed your schema and a refusal followed. A mismatched tool call leaves nothing to redeem, because that refusal has no fallback credit token.